Reconnecting an MCP server in Claude Code, or switching a disabled server back on from `/mcp`, puts that server through administrator policy again. The order of evaluation is the same as on first load: the lists are merged, the `deniedMcpServers` denylist is consulted, and the `allowedMcpServers` allowlist comes last. Servers that an organization deploys in `managed-mcp.json` go through this evaluation too, although some of them skip the final allowlist step. One exempt group is in-process `type: "sdk"` servers that the launching app registers, excluding desktop app connectors.